**Which listed header is optional when retrieving a project document**

A developer preparing a request for a project document in the Compliance API of the Claude API will find two headers in the endpoint's list, one of them optional. The endpoint is `GET /v1/compliance/apps/projects/documents/{document_id}`. The header that is not labeled optional is the string `anthropic-version`, and the one labeled as an optional string is `x-api-key`.